**Q: First-time contributor here. What does an AI disclosure for a Model Context Protocol PR actually look like? I don't want to get the wording wrong.**

It can be a single plain sentence. The Model Context Protocol (MCP) AI Contribution Policy gives two examples. The short one reads:

> This PR was written primarily by Claude Code.

The more detailed one reads:

> I consulted ChatGPT to understand the codebase but the solution was fully authored manually by myself.

Both examples name the tool and make clear how far its help went. In the first, the agent wrote most of the pull request. In the second, AI helped only with understanding the codebase and the contributor wrote the solution by hand. Write yours so that it describes your own situation accurately.